Amazon Bedrock (bedrock-runtime) lists more models for interleaved thinking, Claude's reasoning between tool calls, than plain Amazon Bedrock does. Both offer it through the Messages API. The additions on bedrock-runtime are Claude Fable 5.2, Claude Mythos 5.2, Claude Opus 5.6, Claude Opus 4.6, Claude Sonnet 5.6 and Claude Sonnet 4.6, along with the Claude Opus 4.5 beta, which works only with the deprecated extended thinking. Claude Mythos 5 runs the other way: of the two platforms, only plain Amazon Bedrock lists it.